Typing the same flag all day gets tedious, and a developer on a language-tutoring app wants to stop. She works against a self-hosted Claude Managed Agents server with the `ant` CLI and also writes code with Claude Code on the same laptop. Her idea is to make her server login the default.

That login is the `ant` profile named `cma-server`, which `cma-server-admin login` writes after she signs in through the company's identity provider. Because she uses Claude Code too, a different profile must be the default. Otherwise, Claude Code can send her token to the Claude API.

She therefore keeps naming the profile explicitly, passing `--profile cma-server` on `ant` commands other than `ant beta:worker`, which ignore that flag. She also runs `export ANTHROPIC_BASE_URL=https://cma.example.com` in the terminal reserved for the server, and she doesn't start Claude Code in that terminal.